An elevator-maintenance firm gives technicians a chat tool over one lengthy service handbook. Answers must show the passage they rest on, and the same handbook goes out with every question.

Two Claude API features cover this together: citations return supporting passages, and prompt caching lets later requests with the same document benefit from cached content. Both settings go on one `document` block, followed by a `text` block with the question. With the Python SDK, where `long_document` holds the handbook text and must reach the minimum cacheable length:

```python
client = anthropic.Anthropic()

response = client.messages.create(
    model="claude-opus-5-6",
    max_tokens=1024,
    messages=[
        {
            "role": "user",
            "content": [
                {
                    "type": "document",
                    "source": {
                        "type": "text",
                        "media_type": "text/plain",
                        "data": long_document,
                    },
                    "citations": {"enabled": True},
                    "cache_control": {"type": "ephemeral"},
                },
                {"type": "text", "text": "How is the door sensor reset?"},
            ],
        }
    ],
)
```

The cache holds the handbook content. The citation blocks in the response cannot be cached directly.